Turning on the **Compliance API** toggle in a standalone Claude Console organization does not upgrade admin credentials that already exist. An older key, made while the Compliance API was off, lacks `read:compliance_activities` and will never acquire it, so it cannot read the Activity Feed. The fix is a fresh Console Admin API key (`sk-ant-admin01-...`), created by an organization admin after enablement, because this key type takes its Compliance API scopes at creation and keeps exactly those.